**What happens to shared plugins when a member leaves**

A person's departure from a Claude Team or Enterprise organization does not end their sharing. Colleagues who received items such as plugins and skills from that person can go on using them. An Owner can find out how many former members still share items from a notice in Organization settings, shown on the Inventory tab of Plugins & skills or, in the layout with a Library group, on the Plugins page.